**My AWS credentials are valid, yet Claude Code gets a 403 from the Bedrock Mantle endpoint, and the message doesn't mention any permission. I assume my IAM policy is still missing something?**

That combination points to model access for your account. When a `403` from the Amazon Bedrock Mantle endpoint names no IAM action and your credentials are valid, your AWS account has not been granted access to the model that Claude Code requested. Contact your AWS account team and request access to that model.

Granting an IAM action is the fix for the other kind of Mantle `403`, where the error names a `bedrock-mantle:` action. In that case you grant the named action to your IAM identity.